**Federation is configured. What's the next move?**

*We finished setting up Workload Identity Federation this morning, and I figured cURL calls to the Claude API would now just work. I still have no credential to send, though.*

One step remains: the token exchange. Your workload presents its identity token and receives a Claude API access token in return. Put that access token in the environment variable `ANTHROPIC_AUTH_TOKEN`, and your cURL request can read it from there, for example to create a Claude Managed Agents (beta) session. Keep the variable confined to the shell that runs the cURL request. It takes precedence over your federation settings, so it shouldn't be set in the environments of other processes that rely on federation.